When one invocation in Anthropic Sandbox Runtime (srt) is allowed an extra host, a masked credential does not gain that host by default, because its `injectHosts` scope defaults to `network.allowedDomains` and that array is left unchanged. The extra host is also absent from the output of `getConfig()` and `getNetworkRestrictionConfig()`. At dial time the proxy still applies its resolved-address check on what the name resolves to, and an IP literal among the extra entries earns no exemption. This is the behaviour of a per-command list registered with `registerCommandNetworkLists`, which never becomes part of `network.*`.